# What RBAC Roles grant for a Connector in Claude Enterprise

An RBAC Role is a role used for role-based access control, and in a Claude Enterprise organization it can grant access to a Connector. The List Connector RBAC Roles endpoint of the Connectors API reports those grants for one Connector at a time: `GET /v1/organizations/connectors/{connector_id}/rbac_roles`, where `connector_id` is the Connector's ID and begins with `mcpsrv_`. The Connectors API is in beta. Only Claude Enterprise organizations can use it, and it is not offered to Claude Platform (Claude Console) organizations or to organizations that have HIPAA readiness enabled.

The list covers every RBAC Role in the organization, with one entry each, including roles that grant nothing for the connector. Entries follow the order in which the List RBAC Roles endpoint returns the roles. When the organization has no RBAC Roles, the list is empty.

Each entry states the role's level of access in `permission`:

| Value | Meaning |
|---|---|
| `allow` | Members need not approve each tool call. |
| `ask` | Members approve tool calls. |
| `blocked` | The role does not grant the connector. |
| `custom` | The role grants some of the connector's tools individually. |
| `unknown` | The endpoint did not read the role's grants; this is not the same as `blocked`. |

These entries describe roles, and roles are only part of what decides a person's access. RBAC Roles limit only members whose organization role is `managed`. For such a member, a grant from any one of the RBAC Roles they hold is enough to use the connector, so a `blocked` entry for one role does not shut out a member who also holds a granting role. The Connector's own `enabled` switch and its `tool_policies` continue to apply on top of the role's grant.